**Q: Where does the logo go on slides under the pitch-deck skill in anthropics/financial-services, and are there sizing rules?**

Top-right is the typical position. The pitch-deck skill, which belongs to the Pitch Agent plugin and populates investment banking PowerPoint templates, uses the word "typically" for that location, so it describes the usual placement and not an absolute one. Two further conditions come with it. The logo keeps a consistent size across slides, and it must not overlap content. The logo itself comes from the file provided in the task materials. Before delivery, the skill's Final Quality Checklist returns to the point with the item "Logo present and correctly positioned."